An operations engineer has built a log-triage bot on Claude Managed Agents. In another project, which calls the Messages API directly, she showed users a short line about what Claude was working on as it thought. She searches the agent's settings for the same switch and finds nothing.

That feature is thinking titles, a beta that exists only on the Messages API. There, a streamed request enables it by setting `thinking.display` to `"titles"` and sending the `thinking-display-titles-2026-12-01` header. Managed Agents has no equivalent, because an agent has no `thinking` field, and without that field there is no display setting to change.

To show how the triage bot is getting on, she follows the agent's progress with session events, which is the route Managed Agents offers for this purpose.